**Halfway through a Claude Managed Agents session I realized it should use a different credentials vault. How do I switch it?**

An existing session can't be switched. The `vault_ids` field, which names the vaults (the resources that hold credentials) for a session, is create-only. You pass it to CreateSession (`POST /v1/sessions`), and an UpdateSession request (`POST /v1/sessions/{session_id}`) that contains `vault_ids` is rejected.

Create a new session with the vault IDs you need. If your code also updates sessions for other reasons, such as a new `title` or `metadata`, keep `vault_ids` out of those request bodies so that they aren't rejected. Both endpoints are beta and require `anthropic-beta: managed-agents-2026-04-01`.